The Leadfeeder connector for Claude includes four tools for custom fields and web visit feeds. Custom fields are covered by `create_custom_field` and `delete_custom_field`. Custom feeds of web visits are covered by `create_web_visits_custom_feed` and `delete_web_visits_custom_feed`. Leadfeeder, according to its Claude marketplace listing, shows which companies are visiting a user's website and how well they fit the user's ideal customer.